**HTTP 401 for a mismatched Zoom webhook signature**

Status 401 is what a caller receives when the `x-zm-signature` header of a Zoom webhook does not match the signature that the server computes from its webhook secret. The server records the failure through `console.error` and replies with `res.status(401).send('Invalid signature')`, so no meeting event handler runs for that request. This rejection path belongs to the `POST /webhooks/zoom` Express route in Step 3 of "Meeting Details with Event Subscription", a use case in the partner-built Zoom plugin of the anthropics/knowledge-work-plugins repository.